**Code review: removing workspaces with the Anthropic TypeScript SDK's beta organization API**

A pull request added cleanup code that detaches a workspace from a federation rule and from a service account. Here `client` is an SDK client, and each variable ending in `Params` holds the parameters object for its call.

```ts
await client.beta.organization.federation.rules.workspaces.remove(federationRuleID, ruleRemoveParams);
await client.beta.organization.serviceAccounts.workspaces.remove(serviceAccountID, accountRemoveParams);
```

**Reviewer:** Both lines put the wrong ID first. I can see where the pattern came from. On `client.beta.organization.federation.rules.workspaces`, `list` and `add` start with `federationRuleID`. They send a GET and a POST to `/v1/organizations/federation_rules/{federation_rule_id}/workspaces`, and they return `BetaFederationRuleWorkspacesPageCursor` and `BetaFederationRuleWorkspace`. On `client.beta.organization.serviceAccounts.workspaces`, `list` and `add` start with `serviceAccountID`. They use GET and POST on `/v1/organizations/service_accounts/{service_account_id}/workspaces`, and they return `BetaServiceAccountWorkspaceMembersPageCursor` and `BetaServiceAccountWorkspaceMember`.

The `remove` method is the exception on both resources. Its signature is `remove(workspaceID, { ...params })`, so the workspace ID leads:

```ts
await client.beta.organization.federation.rules.workspaces.remove(workspaceID, ruleRemoveParams);
await client.beta.organization.serviceAccounts.workspaces.remove(workspaceID, accountRemoveParams);
```

The first corrected call sends `DELETE /v1/organizations/federation_rules/{federation_rule_id}/workspaces/{workspace_id}`. The second sends `DELETE /v1/organizations/service_accounts/{service_account_id}/workspaces/{workspace_id}`.

**Author:** Does `remove` hand back the same type that `add` does?

**Reviewer:** It does not. Each `add` has its own return type, but both `remove` methods return a `WorkspaceRemoveResponse`. Please annotate any stored result with that type. These methods are beta, so keep the `client.beta` prefix on every call.